**Q: Testing a skill I just published through our bootstrap endpoint. I clicked New chat in Claude for Excel, sent a message right away, and the skill wasn't there. A minute later it was. Bug?**

That is normal for Claude for M365 on a third-party deployment. The load runs in the background and a chat never waits for it. A message sent before the load ends goes without the new skill, and a message sent afterward has it.

The skills of a load become available together, when its last download ends, so one slow file delays the rest. A list of skills that is open at that point shows the new skill. If the refresh call fails or takes more than 10 seconds, the add-in keeps the skills that it has.